**I'm new to this and unsure how to phrase things. What sort of request can I make once idealista is hooked up to Claude?**

Ordinary sentences are what idealista's listing in the Claude marketplace suggests. It offers three example requests for its property search:

- "show me flats with a lift in the Malasaña area of Madrid for under €1,000 a month"
- "find a motorcycle garage in Lisbon"
- "any rooms with a private bathroom and terrace in Florence?"

The first combines a neighbourhood, a feature and a monthly price limit. The second asks for a garage instead of a home, and the third asks for a room with two particular features. Each example names a city: Madrid, Lisbon or Florence.